**Anthropic SDK or AWS SDK for Claude on Bedrock: what changes between them?** *Choosing for a new Python job on `bedrock-runtime`.*

Both routes work. Anthropic's client SDKs support Amazon Bedrock, and an AWS SDK such as Boto3 can call it directly:

```bash
pip install "boto3>=1.28.59"
```

One difference is who sets the API version. When you call `InvokeModel` through an AWS SDK, you put `anthropic_version` in the request body yourself, so the Anthropic SDK's default never touches those requests. The latest Anthropic SDK sends `2026-10-21` by default, which Claude models numbered 4.6 or lower don't support on Bedrock and can answer with a 400. On the Anthropic route, those models call for an SDK version from before `2026-10-21`.